# Review notes: token handling in a draft Claude Tag gateway

A Claude Tag gateway sits between Claude and your internal services and verifies the JSON Web Token (JWT) that Claude sends in the `Authorization: Bearer` header of every request. These notes cover a draft gateway's behavior and the change each point needs.

**The draft rejects any `jti` it has already seen.** Remove this rule. Claude reuses one token across a session's requests for about five minutes, or until the gateway answers 401 to it, so a repeat is not a replay. Do not assume one token per session either, because a busy session can have many in use at once.

**The draft matches the issuer loosely.** Require exactly `https://identity.anthropic.com/agents`.

**The draft accepts several signing algorithms.** Allow ES256 and nothing else.

**The draft rejects an unknown key ID at once.** First refetch the key set from `https://identity.anthropic.com/agents/jwks.json`, the `jwks_uri` named in the discovery document at `https://identity.anthropic.com/agents/.well-known/openid-configuration`.

**The draft compares `aud` to a string by hand.** The claim is a one-element JSON array, so use the audience option of a standard JWT or OIDC library. The expected value is the gateway address as the console stores it, with the host lowercased.

**The draft allows several minutes past `exp`.** Tokens expire 10 minutes after issue, and the allowance for clock skew is up to 60 seconds.

**The draft copies incoming headers to the internal service.** That forwards the Claude Tag token, which must never go downstream. Overwrite `Authorization` with your own credential.

**The draft trusts the request path.** Before adding the credential, check that the exact outgoing address still points at your own service and that the service will read it as a route this agent may use.